On Monday, Mei, a freelance contractor who maintains a Zoom chat integration for a design agency, gave the app an extra permission in its Zoom Marketplace settings. By Wednesday the designers who had connected the app months earlier were still unable to use the new feature, though the settings looked right.

The team-chat skill of the partner-built Zoom plugin for Claude (anthropics/knowledge-work-plugins on GitHub) flags this as a pitfall in its scopes reference. Scopes are the named permissions an app requests, such as `chat_channel:read`. The warning reads: "After adding scopes in Marketplace, users often need to reauthorize to grant them."

Adding a scope and having a user grant it are therefore separate steps. Mei's next move is to ask the designers to authorize the app again, then retry the feature. The reference says "often", so reauthorization is a likely requirement and is not claimed for every case.